**What error type does the Anthropic Go SDK return for a failed API response?**

*Claude API call returned a non-success status. What's inside `err`? Support will want an ID.*

You get an `*anthropic.Error`, the type that the Anthropic Go SDK uses whenever the Claude API answers with a non-success status code. It holds the `StatusCode`, the `*http.Request` and `*http.Response` for the call, and the JSON of the error body, much as other response objects in the SDK do. It also holds `RequestID`, taken from the response headers, which is the value that helps when you troubleshoot with Anthropic support.

With `err` returned from a call such as `client.Messages.New()`:

```go
var apierr *anthropic.Error
if errors.As(err, &apierr) {
	println("Status:", apierr.StatusCode)
	println("Request ID:", apierr.RequestID)
}
```